After compiling Anthropic's command-line tool from source, a developer of a chess-club pairing app went hunting through folders for the executable, intending to copy it somewhere her shell would look.

No hunting or copying is needed. When the `ant` CLI for Claude Platform is installed with `go install`, a route that requires Go 1.26.11 or later, the binary is placed in `$(go env GOPATH)/bin`. The shell finds `ant` by name only when that directory is on `PATH`, the list of folders it searches for commands. If it isn't there yet, one more line adds it:

```bash
go install github.com/anthropics/anthropic-cli/v2/cmd/ant@latest
export PATH="$PATH:$(go env GOPATH)/bin"
```

The second command appends the Go binary directory and keeps the existing entries. Developers whose `PATH` already includes that directory can skip it and go straight to commands such as `ant auth login`.